The `.rtms_stopped` event marks the end of a Zoom RTMS media stream, and it is issued for the meeting, webinar or session that was being streamed. After it arrives, the app closes its sockets and cleans up. The RTMS lifecycle document in the Zoom plugin for Claude shows this as the last stage of a flow that opens with an `rtms_started` webhook and uses a signaling WebSocket and a media WebSocket.